Whether a Ruby codebase is touched by the new message types depends on how it represents messages. Under Claude API Ruby SDK v2 (API version `2026-10-21`), hash literals work as before, but code that creates or examines message objects now deals with `Anthropic::UserMessageParam`, `Anthropic::AssistantMessageParam`, or `Anthropic::SystemMessageParam`. Together those classes form the union `Anthropic::MessageParam`, and three beta classes similarly form `Anthropic::Beta::BetaMessageParam`.